A CI job calling `https://api.anthropic.com/v1/messages` authenticates with a Workload Identity Federation token, and a developer who has a Developer API key may send that key in the token's place. A developer signed in through the `ant` CLI can reuse that sign-in from cURL with these headers:

```bash
-H "Authorization: Bearer $(ant auth print-credentials --access-token)" \
-H "anthropic-version: 2026-10-21"
```

The substitution runs `ant auth print-credentials --access-token`, the command that prints the access token from the CLI sign-in for the Claude API request.